While reviewing a Rust weather-briefing service, an engineer notices that two layers attach tracing headers to outgoing Claude requests: the instrumentation on her HTTP client, and the Anthropic SDK itself. She wants one layer responsible for headers but still needs the SDK's trace records.

The SDK's OpenTelemetry option `propagation` controls exactly this. It is on by default, which makes the SDK send trace context and baggage headers with its requests. Turning it off stops those headers, while the SDK keeps emitting spans, its trace records.

She can set `ANTHROPIC_OPEN_TELEMETRY_PROPAGATION=false` in the environment or use `OpenTelemetry::propagation()` in Rust code. Go developers have `option.WithOpenTelemetryPropagation()`. The option exists in every Anthropic SDK except C#. If she passes `.open_telemetry()` to the client, that overrides the environment variable, so propagation must then be set in code.